Environment variables and secure credential stores are where the secrets used by an Agent Skill belong. If an internal contributor submits a Skill with a token pasted into `SKILL.md` or an API key written into a bundled script, the Skill breaks the rule that credentials, passwords included, never appear in Skill content. Enterprise reviewers look for exactly this during the hardcoded credentials check on the pre-deployment review checklist.